**Startup config for a home-built Managed Agents worker on Google Cloud. What goes in it?**

Two identifiers. On Claude Models on Google Cloud (Anthropic managed), where you write your own worker for a Claude Managed Agents (beta) self-hosted sandbox, start the process with the ID of the environment whose queue it serves and with a worker ID that no other worker uses.

The worker ID has to travel with each poll for work: send it in the `Anthropic-Worker-ID` header, and keep the value the same from one poll to the next. The connection check reads `workers_polling` from the environment's work stats and expects at least 1, and it counts only workers that send this header. Leave the header off and your worker is missing from that number.